**I'm budgeting prompt caching for a Claude Sonnet 5 app. What do writes and reads actually cost?**

Three rates apply to prompt caching on Claude Sonnet 5, each quoted per million tokens (MTok). Writing to the 5-minute cache costs $2.50 / MTok, and writing to the 1-hour cache costs $4 / MTok. Reading from the cache costs $0.20 / MTok, which is 10% of the model's $2 / MTok base input price. So both kinds of write are priced above ordinary input, while reads are far below it. Keep the 10% figure tied to Claude Sonnet 5 in your spreadsheet, because the cache read percentage differs from one Claude model to another.